`content`, in a Claude Messages API response, is an array of blocks rather than a single string. Every block has a `type`, so a script that wants all of the text has to keep only the blocks where `type == "text"`. With the response JSON stored in the shell variable `response`, this `jq` command prints the `text` field of each such block:

```bash
echo "$response" | jq -r '.content[] | select(.type == "text") | .text'
```